# macOS, Linux and Windows compared: four platform changes in Claude Code 2.1.346

Claude Code 2.1.346 included changes that apply to a single operating system. They differ in purpose and in how a user controls them.

| System | What changed | Control |
|---|---|---|
| macOS | Sandboxed commands can clone or create git repositories inside the project. | `sandbox.allowNewRepositories` must be on. |
| macOS | Home-folder searches cause fewer "access data from other apps" prompts. | The changelog names no setting. |
| Linux | The sandbox starts the system's `bwrap` and `socat`. | Managed `sandbox.bwrapPath` and `sandbox.socatPath` pick others. |
| Windows | PowerShell commands start sooner. | `CLAUDE_CODE_DISABLE_SHELL_HEAD_START=1` turns this off. |

On macOS, the first change is a new setting for the sandbox, the restricted environment in which commands can run. The second concerns Claude's built-in `rg` search tool, which now skips two folders: `~/Library/Containers` and `~/Library/Group Containers`.

Linux received the only one of the four that Anthropic's changelog marks as breaking. Copies of `bwrap` or `socat` that come first on `PATH` are no longer the ones started, because the system's copies take their place. Anyone who relied on `PATH` order to select a particular copy now has the two managed settings for that choice.

The Windows improvement has a stated scope. It applies on Bedrock, Vertex and Foundry, and with telemetry off.

The controls work in different directions. The macOS sandbox setting grants an ability when switched on, the Linux settings choose alternative programs, and the Windows variable disables an improvement.